A report meant to mirror the per-product groups of the Security posture page cannot be built from the Compliance API. The page arranges controls by product, and the Security posture results response lacks what is needed to reconstruct that arrangement. A developer can still break the controls down by the one grouping field the response offers, as long as the resulting rows are not expected to match the page's. That field, found on each control entry, is `section`.